At a property management company, Tomasz built an assistant that sends an entire lease handbook to Claude with every tenant question. Replies are slow, the bill keeps climbing, and next year's longer handbook may not fit at all.

These symptoms match the known drawbacks of putting a whole large document into a prompt on the Claude API:

- Prompt length has a hard limit, so a document can simply be too long.
- Very long prompts make Claude less effective.
- Processing a larger prompt costs more.
- Processing a larger prompt takes more time.

Retrieval Augmented Generation (RAG) is the alternative for Tomasz. It splits the handbook into chunks ahead of time and puts only the chunks relevant to a tenant's question into the prompt, which gives smaller prompts that are cheaper and faster.